A bioinformatics postdoc remembers writing a good prompt about cleaning sequence files, but it was in a different project a while ago. He wants to find it from the repository he is in now, and later he wants to look only at what he typed in this one.

Claude Code's history picker, opened with Ctrl+R, handles both. Claude Code 2.1.129 made it default to searching all prompts across all projects, which matches how it behaved before 2.1.124. He presses Ctrl+R and searches, and prompts from the other project are included without any extra step.

When the wide search returns too much, he presses Ctrl+S, which narrows it to the current project or session. The broad search is the starting point on 2.1.129, and the narrow one is a keystroke away.